A founder building an agent that drafts financial models for restaurant franchises wonders how many attempts it should get to meet his standard. On Claude Managed Agents, an Outcome pairs a task with a grading rubric, and its `max_iterations` field bounds the iterations. Anthropic's launch-your-agent skill sets that field to 3 by default, written `max_iterations: 3` in its starting build.

The skill raises the value toward 5–10 only when two conditions both hold: the task is genuinely hard to nail, and the run cost is acceptable. If his models prove hard to get right but he finds longer runs too expensive, the default stays. The maximum is 20. The setting is decided in Q2 of the skill's founder interview, the question about what a good result looks like, together with the Outcome's `description` and rubric.